Check where the service expects its API key before vaulting that key for Claude Managed Agents. For most services the answer is a request header, so substitution in the body isn't needed. Skipping it also reduces exposure, because an agent frequently assembles request bodies from whatever content it is handling, which makes the body the wider surface. On an `environment_variable` credential, the narrower configuration that matches this case is `injection_location: {"header": true}`, where `injection_location` is the field that picks the request parts receiving the secret.